Having merged the last fix from a round of AI-assisted scanning, a software architect at a publishing company asks whether anything should carry over into the next round.

Anthropic's guide "Using LLMs to secure source code" describes patching as the step that closes the find-and-fix loop, the repeating cycle of discovery, verification, triage and patching. Fixing the vulnerabilities is one part of it. Patching also helps improve the threat model, which decides what counts as a vulnerability in the system, based on verified findings. That means updating trust boundaries or the components that need more scrutiny. Past findings are fed into the next scan's context as well.

The architect therefore revises the threat model and hands this round's findings to the next scan. According to the guide, each cycle hardens the codebase and makes the next scan better informed.